# How to add Claude Code to a GitLab pipeline with the quick setup

The quick setup is the fastest way to try Claude Code for GitLab CI/CD (beta) with the Claude API. It needs one variable and one job.

**Step 1: store the key.** Open **Settings** → **CI/CD** → **Variables** and add `ANTHROPIC_API_KEY`. Mask it, and protect it as needed.

**Step 2: add the job to `.gitlab-ci.yml`.**

```yaml
stages:
  - ai

claude:
  stage: ai
  image: node:24-alpine3.21
  rules:
    - if: '$CI_PIPELINE_SOURCE == "web"'
    - if: '$CI_PIPELINE_SOURCE == "merge_request_event"'
  variables:
    GIT_STRATEGY: fetch
  before_script:
    - apk update
    - apk add --no-cache git curl bash
    - curl -fsSL https://claude.ai/install.sh | bash
    - export PATH="$HOME/.local/bin:$PATH"
  script:
    - /bin/gitlab-mcp-server || true
    - echo "$AI_FLOW_INPUT for $AI_FLOW_CONTEXT on $AI_FLOW_EVENT"
    - >
      claude
      -p "Task: ${AI_FLOW_INPUT:-'Review this MR and implement the requested changes'}"
      --permission-mode acceptEdits
      --allowedTools "Bash Read Edit Write mcp__gitlab"
      --debug
```

Adjust the `rules` to match how you want the job to start: manual runs, merge request (MR) events, or web/API triggers when a comment contains `@claude`.

Keep the `export PATH` line. The installer puts `claude` in `~/.local/bin`, and the `node:24-alpine3.21` image doesn't have that directory on its PATH.

The first `script` line is optional. It starts a GitLab MCP server if your setup provides one. The final command passes the task with `-p`, taking it from `AI_FLOW_INPUT` when that variable has a value and falling back to a request to review the MR and implement the requested changes.

**Test it.** With both pieces in place, run the job by hand from **CI/CD** → **Pipelines**. You can also trigger it from an MR, which lets Claude propose updates in a branch and open an MR if one is needed.